**401 or 403: which status a rejected request gets**

Problems with the token's presence or validity lead to 401, and problems with permission lead to 403. A request arriving without any token gets 401 Unauthorized; one whose token fails validation gets 401 Invalid Token. Past those checks, absent scopes produce 403 Insufficient Scope, and missing resource access produces 403 Forbidden. These four outcomes are the failure branches of the authorization decision flow that the Zoom plugin for Claude documents in its authorization-patterns reference, as an example for developers' own applications.